Questioning a founder about each configurable building block of Claude Managed Agents is one way an interview can go wrong, and withholding a building block that the job really depends on is another. The goal is narrower than either: find out what the first version, v0, needs on top of the default starting point. That is the principle the launch-your-agent skill sets for its founder interview, where it appears as the line "Start from the defaults, build what the job needs."